# Troubleshooting the Postgres reference session store (Claude Agent SDK for Python)

These entries cover `PostgresSessionStore`, the example `SessionStore` adapter that keeps session transcripts in the Postgres table `claude_session_store`. It is a reference implementation, not packaged and not maintained as production code.

**All Postgres adapter tests show as skipped.** This is expected when `SESSION_STORE_POSTGRES_URL` is unset. S3 and Redis have the in-process mocks `moto` and `fakeredis`, but nothing comparable exists for Postgres, so its tests only run live. Set the variable to the URL of a real Postgres server.

**The adapter has a `delete()` method, yet no session ever disappears.** The method is called only when you invoke the SDK's `delete_session_via_store()`. Once called, it cascades to the session's subpath rows, the rows whose `subpath` column is not the empty string that marks the main transcript.

**`cleanupPeriodDays` is configured, but database rows remain.** That CLI setting governs a different copy of the data. It sweeps local-disk transcripts under `CLAUDE_CONFIG_DIR`, and it does so independently of what the adapter holds in Postgres.

**An earlier session is in Postgres and needs to be continued.** Check that `ClaudeAgentOptions` receives both the store instance and the previous session's ID:

```python
from claude_agent_sdk import ClaudeAgentOptions, query

# store is a PostgresSessionStore(pool=pool)
async for message in query(
    prompt="Continue where we left off",
    options=ClaudeAgentOptions(
        session_store=store,
        resume="previous-session-id",
    ),
):
    ...
```

Replace `"previous-session-id"` with the ID of the session to resume.